**Two nearly identical names in the Anthropic Java SDK: `putAdditionalBodyProperty()` and `putAdditionalProperty()`. Is one an alias for the other?**

They are different methods that belong to different builders. `putAdditionalBodyProperty()` is on the builder of a params class such as `MessageCreateParams`, and you read the result with `_additionalBodyProperties()`. `putAdditionalProperty()` is on the builder of a nested class such as `Metadata`, and you read the result with `_additionalProperties()` on the nested object.

```java
MessageCreateParams params = MessageCreateParams.builder()
    .maxTokens(1024L)
    .addUserMessage("Hello, Claude")
    .model(Model.CLAUDE_OPUS_5_6)
    .putAdditionalBodyProperty("secretProperty", JsonValue.from("42"))
    .metadata(
        Metadata.builder()
            .putAdditionalProperty("secretProperty", JsonValue.from("42"))
            .build()
    )
    .build();
```

Each method adds an undocumented property and takes a name plus a `JsonValue`, the SDK's raw JSON type. For security reasons, pass them only trusted input data.